**I'm new to product management and always end up guessing at my metric targets. What does Anthropic's metrics-review skill say I should actually look at?**

The metrics-review skill in Anthropic's product-management plugin lists five things to weigh. Baseline comes first: the metric's current value, which must be reliable before you set any target. Benchmark is what comparable products achieve, with industry benchmarks supplying context. Trajectory is the trend the metric is already on. Effort is how much investment stands behind the goal, and the skill says bigger bets warrant more ambitious targets. Confidence is how sure you are of hitting the number; here the skill suggests setting a high-confidence "commit" along with an ambitious "stretch". If you lack a trustworthy current value, establish that before working through the other four.